# What goes in and what comes out: capacity on Claude Sonnet 5.6

Two limits shape a request to Claude Sonnet 5.6. The context window is 1M tokens, and the maximum output on the synchronous Messages API is 128K tokens. Claude Fable 5.2, Claude Opus 5.6, and Claude Haiku 5.5 carry the same pair of numbers, so switching among these four models gains no room in either limit.

The kinds of content are asymmetric as well. Claude Sonnet 5.6 takes text and images as input and produces text. It can be shown a photographed whiteboard together with meeting notes, and its answer will be written.

Tokens are an awkward unit for humans, so conversions help. On the current tokenizer, which arrived with Claude Opus 4.7, a million tokens holds roughly 555k words, or about 2.5M Unicode characters. Models that predate Claude Opus 4.7 fit around 750k words in the same million. Another rule of thumb equates 200k tokens with roughly 150k words, a ratio that matches the older 750k figure. A 700k-word corpus illustrates the gap: it fits in 1M tokens at the older density and overflows at the current one.

Some models can exceed 128K tokens of output by a separate route. On the Message Batches API, the beta header `output-300k-2026-03-24` raises the ceiling to 300k tokens for these models:

- **Opus:** Claude Opus 4.6, 4.7, 4.8, 5, and 5.5
- **Sonnet:** Claude Sonnet 4.6, 5, and 5.5
- **Haiku:** Claude Haiku 5.5

Claude Sonnet 5.6 is not listed, so a design built on it should plan for 128K tokens per response. Of the four current models compared above, only Claude Haiku 5.5 appears among those supporting the header.